**The `BetaComplianceReviewItem` object**

`BetaComplianceReviewItem` is what `GET /v1/compliance/review/items/{item_id}` returns in the Claude API's beta Compliance API. Its `type` is always `compliance_review_item`. The other fields are `actor`, `content_expires_at`, `created_at`, `details`, `item_id`, `organization_id`, `read_reason`, `user_profile_id` and `workspace_id`. For a message, `created_at` is when Anthropic received the call and `organization_id` is the UUID of the organization that sent it. `user_profile_id` (`uprof_...`) is null when none was recorded, and `workspace_id` (`wrkspc_...`) is null when no workspace is attributed.